Write down the domain while the tunnel's detail page is open in the Claude Console if you are provisioning an MCP tunnel by hand, because the Helm chart will need it. MCP tunnels are in research preview on Claude Platform. An install with `setup.enabled` true gets the domain from its Secret, passed along as a `-tunnel-domain` flag. With `setup.enabled` false there is no such injection, so `values.yaml` must carry the domain under `gateway.config.tunnel_domain`.